**Why a bookmarked MCP Inspector page still works**

Reloading the MCP Inspector web client at its bare URL, or opening it from a bookmark, succeeds even though the address carries no session token (the per-launch credential for the backend's `/api/*` routes). Each page load delivers an `index.html` with the token injected into it, and the browser app looks there before anywhere else. Next in priority comes the `?MCP_INSPECTOR_API_TOKEN=...` query string used in the launcher's printed URL, and `sessionStorage` is the last resort. The injected, top-priority value is `window.__INSPECTOR_API_TOKEN__`.